**Q: Which of my MCP tools should be returning files to Claude? I was thinking of attaching a diagnostic file whenever a tool fails.**

Skip that idea. A Claude connector should return a download target, meaning an entry in the `downloads` array under `_meta["io.modelcontextprotocol/files"]`, only in a result without `isError: true`. The target should come from a tool that is meant to hand over a file. An export tool is the typical case: the user asks Claude for an export from your product, and the tool's result lists the file.

Make that tool safe to repeat, so that running it again causes no harm. Downloads depend on the MCP File Uploads and Downloads extension, which is experimental, and they work for connectors added from the Connectors Directory.